Text editor tool requests are priced like requests that use any other Claude tool. The tool, which lets Claude view and modify text files, follows the standard input and output token pricing of whichever Claude model handles the request. On top of the base tokens, the tool needs additional input tokens. For `text_editor_20250728`, the addition is 974 tokens on Claude 4.7 and later models and Claude Mythos Preview, or 745 tokens on Claude 4.6 and earlier models.